If a person's Salesforce permissions hide certain data from them, Claude cannot see that data on their behalf either, because it is signed in as that person's own Salesforce account. When Claude proposes a change, the default behavior is to request the user's approval first and write afterward. These two rules describe what Claude can see and do through Salesforce in Claude, a beta plugin on paid plans for Salesforce-approved organizations.